**Q: What happens in Binti when a family doesn't speak English?**

Binti Translate covers that case. It is one of three Claude-powered features in the platform of Binti, a technology company that serves child welfare agencies. Families can complete forms in their preferred language, and their responses are automatically translated for caseworkers. Anthropic's case study on Binti names two effects: the feature reduces interpretation costs, and it ensures that non-English-speaking families can fully participate in the process. The other two Claude-powered features are Binti Form and Case Note Completion and Chat with Binti AI.